**Curious thing in our setup: `axt-verify run` seems to re-read events it handled days ago. Is that a bug, and can I tune it?**

That is intended. When verifying the Access Transparency transparency log (in beta), `axt-verify run` does not resume exactly where it stopped. It finds the newest event the previous run read and begins 7 days earlier, measured by `created_at`. Events that the Activity Feed lists late or out of order are caught that way.

Seven days is longer than the feed's delivery time of 2 business days, so an event that arrives late still lands inside a later run's window. If you need a different duration, the `--overlap` flag changes it.